**Cleanup job for my seen-IDs store: do I measure age from today, or from the activity's `created_at`?**

Neither. For a Security posture SIEM integration on the Compliance API, compare two times that you record yourself: when you stored the `id`, and the latest recorded start of a daily 15-day re-read that completed. Delete an `id` only if you stored it more than 16 days before that start.

Suppose the latest completed daily re-read started on November 20 at 02:00 UTC. IDs stored before November 4 at 02:00 UTC may go, and the rest stay. If daily re-reads stop completing, the recorded start doesn't advance, so the deletion cutoff holds still as well.